The `anthropics/claude-for-financial-advisors` GitHub repository, home of the Claude for Financial Advisors plugin, is not actively monitored. Its CONTRIBUTING.md file covers three things: how the plugin is put together, the design rules to keep when forking or adapting it, and the CLA requirement that applies in case a pull request is ever reviewed. Reports of security vulnerabilities follow the process described in a separate file, SECURITY.md.